At a university research lab, Dr. Okafor's systems administrator has been asked to remove a service account from a finished project's workspace. She knows that the call needs a special token but not where to obtain it.

The Claude API's Remove Workspace From Service Account endpoint (`DELETE /v1/organizations/service_accounts/{service_account_id}/workspaces/{workspace_id}`) needs an OAuth access token with the `org:admin` scope, and that token has two possible origins. The first is a login command that requests the scope:

```bash
ant auth login --scope org:admin
```

The second is a workload identity federation (WIF) rule. Either route yields a token that the endpoint takes. An Admin API key is not a third option, because this endpoint does not accept Admin API keys. With the token in hand, she sends it as the bearer value in the `Authorization` header of the DELETE request.